`thinking={"type": "adaptive"}` and `output_config={"effort": "high"}` are the arguments that give an Anthropic Python SDK request adaptive thinking, where Claude determines how much to reason. Here `high` is just an example level:

```python
client = anthropic.Anthropic()

client.messages.create(
    model="claude-opus-5-6",
    max_tokens=16000,
    thinking={"type": "adaptive"},
    output_config={"effort": "high"},
    messages=[{"role": "user", "content": "..."}],
)
```

This Claude Opus 5.6 call replaces an extended-thinking call on `claude-opus-4-6` that passed `thinking={"type": "enabled", "budget_tokens": 10000}`. Both versions use `max_tokens=16000`.